**Why the Claude Desktop in-app allowlist may not populate**

When the in-app allowlist in Claude Desktop fails to populate the available registry on a managed computer, the machine's enterprise policy is the thing to check. On Team and Enterprise plans, a policy at the user-machine level takes precedence over the allowlist. An administrator who relies on the allowlist should confirm that two keys are not "false": `isDesktopExtensionEnabled`, which controls extensions, and `isDesktopExtensionDirectoryEnabled`, which controls extension directory access.